**Does a message thread cache my prompt automatically?**

*I switched my Claude API agent to message threads. Since the server now holds the conversation, I assume caching is handled and I can delete my `cache_control` settings?*

Keep them. Message threads (a beta feature enabled with the `message-threads-2026-08-12` header) hold a conversation on the server for a short time so that later requests carry only new messages. Holding the conversation is separate from prompt caching, and a thread caches nothing on your behalf. Prompt caching behaves the same with or without a thread: you decide where the cache breakpoints, the `cache_control` markers, are placed. You can send a top-level `cache_control` on each request, or put breakpoints on individual blocks yourself.